**Old reminders that cost no tokens**

A tutoring app on Claude Platform might add a brief instruction on each turn and leave past ones in the history. In a beta released on September 1, 2026, those past instructions cost no tokens, don't stack up, and leave the prompt cache and later thinking blocks valid. Each one is a mid-conversation `role: "system"` message marked `clear_at: "next_user_message"`, rendered only for its own turn and sent with the `mid-conversation-system-clear-at-2026-08-21` header. These are turn-scoped system messages.